To give Claude the same access throughout one Slack workspace, an admin adds it on that workspace's page in Claude Tag or applies a bundle, a group of access items, to the workspace. Covering all paired workspaces at once takes one level higher: the **Slack** page, where added access or an applied bundle flows down to each of their channels. Slack Connect channels shared with another company are left out, since credentials inherited from the workspace or the **Slack** page stop short of them.